**Q: My Python process only claims work and spins up a separate container per item. Who's supposed to make the stop call, the poller or the container?**

The container. When each claimed work item in self-hosted Claude Managed Agents (beta) goes to a separately launched sandbox, that sandbox owns the stop call. Tell the Python SDK's poller so by passing `auto_stop=False`:

```python
async for work in client.beta.environments.work.poller(
    environment_id=environment_id,
    environment_key=environment_key,
    auto_stop=False,
):
    await launch_container(work)
```

In this arrangement the host's duties are claiming work and launching the sandbox through your own function, `launch_container` here, with the work item's secret forwarded and the environment key kept on the host.